About an hour is how long an active Claude Code session can take to notice, on its own, that its Claude Enterprise organization now has the HIPAA configuration applied. That timing holds for a session that is running and in use. An administrator who wants to verify a managed computer without waiting can skip the delay by restarting. Quitting the session and launching `claude` again in a terminal makes Claude Code fetch the HIPAA configuration immediately.